Letting users sign in with their Entra ID accounts inside Claude Desktop on 3P (third-party) with Microsoft Foundry depends on two identifiers, a **Directory (tenant) ID** and an **Application (client) ID**. The administrator records both after registering an application in Microsoft Entra ID. To create that app registration, open the Microsoft Entra admin center at https://entra.microsoft.com and follow **Identity → Applications → App registrations → New registration**.